**The answer is a single letter, so `max_tokens: 1` is enough, right?**

*That's what I used with a prefill on Claude Opus 4.5. I'm now calling Claude Opus 5.6 through the Messages API.*

Not on that model. Where thinking is always on or on by default, thinking tokens count toward `max_tokens` along with the visible answer. Claude Opus 5.6 (`claude-opus-5-6`) and Claude Sonnet 5.6 (`claude-sonnet-5-6`) always use adaptive thinking, in which Claude determines when and how much to think. Claude Haiku 5.5 (`claude-haiku-5-5`) uses it when you omit the `thinking` parameter.

Size `max_tokens` for the entire response, thinking included, however short the final text is. Then take the letter from the `text` block, which can come after a `thinking` block.